Priya maintains a release pipeline, and the machine identity it uses still carries a label from a project that ended months ago. She wants a script to fix that one record without touching any others in her organization.

The Claude API handles this with the Update Service Account endpoint. A service account is a named non-human identity in an organization, and the endpoint addresses exactly one of them through the URL:

```
POST /v1/organizations/service_accounts/{service_account_id}
```

The path parameter `service_account_id` is a string holding the ID of the account to change, for example `svac_01SDCCSbTxrXDpWc1phhtcfK`. Priya puts that ID in the path and sends the new `description` in the JSON body. Her call needs an OAuth access token with the `org:admin` scope, because Admin API keys are not accepted.